Inside `claude-lock.json`, the `resources` key maps your Claude Managed Agents resource files to their IDs. You read this file after `ant apply`, the `ant` CLI command for keeping agents, environments and similar resources as files in a repository. Every entry under `resources` is named after the file it came from, so an agent defined in `./agents/summarizer.md` appears under exactly that name. The entry carries an `id`, which is the value to pass to flags such as `--agent` or `--environment-id`.